### Allowing a whole country suffix, or an office hostname

*Chatty one, sorry. We want our Claude Managed Agents research agent to read only British sites, so I tried `co.uk` in `allowed_domains`. A colleague also added `intranet` and `wiki.internal`. All refused. Is that deliberate?*

Yes, all three break the list rules for `web_search` and `web_fetch`. Bare top-level domains and registry suffixes such as `com` and `co.uk` are rejected, so list the specific sites instead, up to 64 per list. Single-label names, meaning names with no dot like `intranet`, are rejected too.

Local names are also out: `localhost` itself, and any host ending in `.localhost`, `.local`, `.internal`, `.localdomain` or `.invalid`. That rules out `wiki.internal`. These rules cover `blocked_domains` as well as `allowed_domains`, and a violation returns a 400 `invalid_request_error`.